Shoppers at a hardware store's kiosk type a question and stare at a blank panel until words show up. The developer chose a new Claude model because its logged delay before the first token was lower, but the panel now stays empty longer. The logged number is time to first token (TTFT), and it isn't the same as time to first visible output. A Claude model that thinks before its first output shows the user something later, even when its TTFT is shorter, because the thinking comes ahead of the reply. For a kiosk, the wait that matters is the one until readable text appears. When comparing candidate models on the Claude API, the developer should time that moment directly on the eval, alongside seconds per completed task, and not rank the models by TTFT alone.